Scratch output and connection attempts are out of direct reach when a Claude Enterprise chat carries on in a session in the cloud. If a script writes a temporary file on the way to a final spreadsheet and Claude never gives that file to the user, the Compliance API cannot download it. To learn about network activity, read the returned tool calls and results, because no connection list exists. The undelivered file is absent from both `files` and `generated_files` in Get chat messages.